**Finding `agentId` without walking nested blocks (TypeScript Claude Agent SDK)**

A completed subagent's ID sits as text inside the Agent tool result, nested among content blocks of different types. Rather than handling each type, you can flatten the content to a string and search it with a regular expression. Only `"assistant"` and `"user"` messages are checked. The flattening step is `JSON.stringify(message.message.content)`, and the pattern is `/agentId:\s*([\w-]+)/`.

```typescript
if (message.type === "assistant" || message.type === "user") {
  const match = JSON.stringify(message.message.content).match(/agentId:\s*([\w-]+)/);
  if (match) agentId = match[1];
}
```